**Lecture notes: the meter and the gate in Claude Managed Agents budgets**

Two mechanisms explain how a session budget, the optional spend ceiling on a Claude Managed Agents session, does its work. One measures and the other blocks.

*The meter.* The platform keeps a running price of what the session consumes, using public list rates. That total is the list cost, and three items feed it:

- model tokens, charged at the list price of the model that served them;
- web searches, at $10 per 1,000;
- session running time, at $0.08 per hour.

The meter ignores contracts. An organization with negotiated discounts hits the cap when the list-price total does, and its billed spend may come in lower.

*The gate.* Ahead of every model request, the platform checks whether consumed list cost has reached the cap, and it pauses the thread if so. A request that has already passed the check runs to completion even when it carries the total over the line. The final figure can therefore exceed the cap by at most one model request per running thread. Async tools loosen this bound, since scripts and calls still open at the cap can continue and push cost further. A budget is best read as a limit on new work, not as an exact stopping point.

*What the client sees.* Once the gate holds, no new model requests are issued and the session goes `idle` with `stop_reason: budget_reached`. This state is a pause. The session is not `terminated`, and both its history and its sandbox are preserved.